# Letter and Reply: Transcribing an Archive of Scanned Pages with Claude

**The letter.** "Our historical society has thousands of scanned diary pages. We run Claude Opus 4.5 on the Claude API, and we want long typed transcriptions at the lowest price. Will batching give us both?"

**The reply.** Scans suit the model's input types: Claude Opus 4.5 reads text and images and produces text only. Its context window is 200K tokens, roughly 150k words of text, and a synchronous Messages API response tops out at 64K tokens.

Batching does lower the price. Batch API requests are 50% off, and for Claude Opus 4.5 that covers both the $5 per million input tokens and the $25 per million output tokens. Ten million output tokens would cost $125 in place of $250.

The extended output limit for batches is a different matter. The Message Batches API allows up to 300k output tokens with the beta header `output-300k-2026-03-24`, but only for these models: Claude Opus 4.6, Opus 4.7, Opus 4.8, Opus 5 and Opus 5.5; Claude Sonnet 4.6, Sonnet 5 and Sonnet 5.5; and Claude Haiku 5.5. Claude Opus 4.5 is not among them, so divide the diaries into smaller requests if you stay on it. The model is also deprecated, so a change is coming regardless.

When you size the job for a newer model, redo the conversion from words to tokens. Models released before Claude Opus 4.7 fit about 750k words into 1M tokens. The tokenizer that Opus 4.7 introduced fits about 555k words, or 2.5M Unicode characters, so the same transcription takes more tokens.